**Where `2026-10-21` goes in a per-user usage request**

The value `2026-10-21` in Anthropic's sample call for per-user token usage is not part of the reporting range, which begins at the `starting_at` query parameter. It is a header value:

```bash
curl -G https://api.anthropic.com/v1/organizations/analytics/user_usage_report \
    -H 'anthropic-version: 2026-10-21' \
    -H "Authorization: Bearer $ANTHROPIC_API_KEY" \
    -d 'starting_at=2026-09-01T00:00:00Z'
```

The header carrying it is `anthropic-version`, which is optional on Get Per-User Token Usage. This legacy Claude API endpoint serves Claude Enterprise organizations whose key has the `read:analytics` scope.